**Briefing: record tools and SuiteQL tools in Claude's NetSuite listing**

*What it is.* NetSuite has a listing in the Claude marketplace, at claude.com/marketplace/plugins/oracle-netsuite, that connects Claude to NetSuite data for analysis and insights. In the listing's own description, it is a flexible and scalable way to connect Claude to NetSuite and to use AI to query and analyze NetSuite data.

*Record tools.* Four of the listed tools have "Record" in their names:

- `ns_createRecord`
- `ns_getRecord`
- `ns_updateRecord`
- `ns_getRecordTypeMetadata`

*SuiteQL tools.* Two others have "SuiteQL" in their names:

- `ns_runCustomSuiteQL`
- `ns_getSuiteQLMetadata`

*What the two sets share.* Each set contains exactly one tool whose name ends in "Metadata". Among the record tools it is `ns_getRecordTypeMetadata`, and among the SuiteQL tools it is `ns_getSuiteQLMetadata`. Both of those names use the verb "get".

*Where they differ.* The record set spans three verbs, which are "create", "get" and "update", with "get" used twice. The SuiteQL set uses "run" once and "get" once. Although the listing's description speaks of querying and analyzing data, the record set also includes the names `ns_createRecord` and `ns_updateRecord`, so the verbs in the tool names extend beyond "get" and "run".

*Count.* These two sets cover six tools on the NetSuite listing, four for records and two for SuiteQL.